An organization may notice Proactive spend in its Claude Tag analytics, meaning work Claude picked up or started in Slack before anyone addressed it, billed to the organization's usage balance. To keep Claude from beginning work unprompted in a particular channel, switch off that channel's **Respond automatically** setting. The control belongs to the individual channel, so it is turned off for the channel where self-started work is unwanted.